# The Anatomy of a PowerPoint Table in OOXML

PowerPoint describes a table in OOXML, its XML file format, as nested elements. The PowerPoint XML Reference of the Pitch Agent's pitch-deck skill, in anthropics/financial-services, shows each layer. Tables are one of its seven topics, along with arrow shapes, text boxes, shapes with fill, image insertion, connector lines and unit conversions.

The outer element is `<a:tbl>`. It opens with table properties, `<a:tblPr firstRow="1" bandRow="1">`, which enclose an `<a:tableStyleId>`. Next comes `<a:tblGrid>`, whose `<a:gridCol>` entries give each column's width in EMUs, the unit this XML uses for lengths. Row definitions follow the grid.

```xml
<a:tbl>
  <a:tblPr firstRow="1" bandRow="1">
    <a:tableStyleId>{5C22544A-7EE6-4342-B048-85BDC9FD1C3A}</a:tableStyleId>
  </a:tblPr>
  <a:tblGrid>
    <a:gridCol w="2000000"/>
    <a:gridCol w="1200000"/>
    <a:gridCol w="1200000"/>
    <a:gridCol w="1200000"/>
  </a:tblGrid>
  <!-- Row definitions follow -->
</a:tbl>
```

Each row is an `<a:tr>` whose `h` attribute is its height in EMUs, as in `<a:tr h="370840">`. A cell, `<a:tc>`, has two parts. Its `<a:txBody>` contains `<a:bodyPr/>`, `<a:lstStyle/>` and `<a:p>` paragraphs, whose `<a:r>` runs pair `<a:rPr>` with the text in `<a:t>`. Its `<a:tcPr>` holds the cell's own properties. Text columns take `<a:pPr algn="l"/>` for left alignment, and numeric columns take `<a:pPr algn="ctr"/>` for centering.

A header row uses the same elements with extra styling. Setting `b="1"` on `<a:rPr>` makes the text bold, a `<a:solidFill>` with `<a:srgbClr val="FFFFFF"/>` inside `<a:rPr>` makes it white, and a `<a:solidFill>` inside `<a:tcPr>` colors the cell background. Color values in the reference's examples, such as `E67E22` and `D35400`, are placeholders that should be replaced with the template's brand colors.